**Finding out the status or owner of work while you're out**

Suppose a colleague needs to know who owns the dashboard rebuild, or how far it has progressed, during your week off. The answer can come from your pinned handoff message, from the history of your personal Slack channel, and from channel memory, the knowledge Claude builds up in a channel over time. To get it, the colleague tags `@Claude` in that channel. This is how your own Claude Tag channel covers for you once the handoff message is in place.